# Filter or group? Narrowing results from List User Activity

By default, the Claude API's List User Activity endpoint (`GET /v1/organizations/analytics/users`, Claude Enterprise plan, `read:analytics` scope) returns per-user activity metrics for a given day, sorted by email address and paginated by cursor. Two parameters reshape that output.

**To see particular members, use `filter[]` with `user_id`.** Filters are written `dimension:value`, and this dimension takes a tagged user id (`user_...`) as emitted in responses.

**To see the members of an RBAC (role-based access control) group, filter on `rbac_group_id`.** The value is either the tagged id (`rbac_group_...`, as emitted in responses and by the spend-limits API) or a bare group UUID. It matches users who held the group at any point during each covered UTC day, known as time-of-usage attribution.

**To see chat activity in one project, filter on `project_id`** with a tagged id (`claude_proj_...`). Each member's row is then limited to their claude.ai chat activity in that project. This filter cannot be combined with `group_by[]` or with an `rbac_group_id` filter, and every count in `chat_cowork_unified_metrics.sessions` is 0 because sessions are not measured per project.

**To see totals per group, send `group_by[]=rbac_group_id`,** the only grouping supported. A user counts toward every group they held during each covered UTC day, so group rows can sum above org-level totals.

Repeated filters mean OR within a dimension and AND across dimensions, up to 100 entries. This request returns either of two users, provided they held the group:

```
GET /v1/organizations/analytics/users?date=2026-03-10&filter[]=user_id:{a}&filter[]=user_id:{b}&filter[]=rbac_group_id:{id}
```

An unsupported dimension in `filter[]` or `group_by[]` returns 400.